**I've used Trainual mostly for onboarding, but we also track goals and reviews in it. Does the Claude plugin cover that side too, or only the training content?**

It covers that side as well. According to its listing on the Claude marketplace, the Trainual plugin lets you pull goals, scorecards, meetings, and team updates into Claude. For performance work, it lets you look up feedback, review cycles, and growth areas. Before a one-on-one, for example, you could ask Claude for a team's current goals and scorecards and then look up the feedback recorded for a review cycle. What comes back is bounded by your Trainual permissions, since access through the plugin follows them.